To create an invoice in QuickBooks Online from within Claude, there is a tool called `create_invoice`; for a journal entry, `create_journal_entry`. Bills and their payments have `create_bill` and `create_bill_payment`, while deposits, expenses, sales receipts and vendor credits have `create_deposit`, `create_expense`, `create_sales_receipt` and `create_vendor_credit`. For deleting a transaction there is `delete_transaction`. All nine tools belong to Meridian Connector for QuickBooks on the Claude marketplace.